**How do I time a streaming Claude call in Python? I want both first token and total.**

Start a clock with `time.perf_counter()` just before sending, then loop over the stream's events. The Claude Cookbook notebook "Latency Optimization on the Claude API" (November 2, 2026) uses the Python SDK this way, with `api` being `client.messages` (or `client.beta.messages` when the request has `betas`):

```python
marks = {}
start = time.perf_counter()
with api.stream(**request) as stream:
    for event in stream:
        if event.type == "content_block_delta":
            kind = event.delta.type.removesuffix("_delta")
            if kind == "text" or (kind == "thinking" and event.delta.thinking):
                marks.setdefault(kind, time.perf_counter() - start)
    message = stream.get_final_message()
marks["done"] = time.perf_counter() - start
```

`setdefault` keeps only the earliest arrival of each kind, and empty thinking deltas are ignored. The `text` mark is time to first token (TTFT), and `done` is time to last token (TTLT). `get_final_message()` hands back the complete message.